**The authorization server sends `iss` back to my MCP client, but its metadata never says it supports that. I assumed I should ignore the parameter in that case. Right?**

That assumption is wrong. In MCP authorization (specification version 2026-07-28), an `iss` that is present in the authorization response always gets compared with the issuer the client recorded before the redirect. It makes no difference whether `authorization_response_iss_parameter_supported` is `true`, `false` or missing from the metadata. The method is simple string comparison, per RFC 3986 Section 6.2.1. Checking an unadvertised `iss` is MCP's use of the local-policy provision in RFC 9207 Section 2.4, and it exists to accommodate authorization servers that begin emitting `iss` before they update their metadata.